Olu maintains one HTTP helper that talks to Claude on several clouds, and it attaches the same dated version header to every call. Now his travel agency is adding Google Cloud through the Google-managed endpoint, and he wants to know whether the helper's habit still fits.

This route needs its own branch. In Anthropic's Messages API example for Google Cloud (Google managed), the API version moves out of the headers and into the JSON request body. The name changes too: the body field is `anthropic_version`, with an underscore, whereas the HTTP header used elsewhere is `anthropic-version`, with a hyphen.

```json
{
  "anthropic_version": "2026-10-21",
  "max_tokens": 1024,
  "messages": [{"content": "Hello, world", "role": "user"}]
}
```

For requests to `aiplatform.googleapis.com` that end in `:rawPredict`, Olu's helper writes this field in place of the header.